`mail.port`, the SMTP port setting of a self-hosted Claude Managed Agents server, has one value that blocks startup: if you set it to `465`, the server doesn't start. STARTTLS is the only way the server connects to the SMTP server, so the SMTP server must offer it. The default for `mail.port` is `587`.